To check one plugin marketplace of a Claude Enterprise organization from a shell, set two environment variables: `MARKETPLACE_ID` for the ID prefixed `marketplace_`, and `ANTHROPIC_API_KEY` for an accepted key, such as an Admin API key with the `read:plugins` scope. Then run:

```bash
curl https://api.anthropic.com/v1/organizations/plugin_marketplaces/$MARKETPLACE_ID \
    -H 'anthropic-version: 2026-10-21' \
    -H "Authorization: Bearer $ANTHROPIC_API_KEY"
```

This curl request calls the Claude API endpoint named Get Plugin Marketplace, part of the Plugins API.